**The `instructions` field on a `memory_store` resource**

`instructions` (`Instructions` in C# and Go) is an optional field on the `memory_store` resource of a Claude Managed Agents session. It tells the agent how to use that memory store, a persistent collection of text documents, during this particular session. The agent sees the text next to the store's `name` and `description`. Its length is capped at 4,096 characters. Memory stores are in beta. A resource entry in Python might look like this:

```python
{
    "type": "memory_store",
    "memory_store_id": store.id,
    "instructions": "User preferences and project context. Check before starting any task.",
}
```